**I want to give Claude Code some extra instructions in a script. Is `--system-prompt` the flag for that? I thought it just added my text on top.**

For adding on top, the flag you want is `--append-system-prompt`. It adds your instructions and keeps Claude Code's default behavior in place:

```bash
claude -p "What does the auth module do?" \
  --append-system-prompt "You are a security engineer. Review for vulnerabilities."
```

The `--system-prompt` flag does something more drastic: it replaces the default prompt entirely. Replacing it has a side effect as well, because the run then starts without the git status snapshot. Choose `--system-prompt` only when a full replacement is what you intend.